**A blocked command that still shows up in the log**

Finding `rm -rf /tmp/build` in `~/.claude/bash.log` although Claude Code refused to run it is expected behavior. It happens when these two command hooks sit under `PreToolUse` with `"matcher": "Bash"`:

```bash
jq -r .tool_input.command >> ~/.claude/bash.log
"$CLAUDE_PROJECT_DIR"/.claude/hooks/block-rm-rf.sh
```

The first records each Bash command, and the second rejects any that contain `rm -rf`. Both execute in parallel, so the logger has already done its work by the time the rejection takes effect. One hook's side effects are not undone or prevented by another hook's `deny`.